Adding numbering to generated FAQ entries takes a plain string substitution in the Claude Cookbook's Python recipe for synthetic test data. The notebook changes the phrase "each with a question and answer format" in Claude's saved plan to "each with a question and answer format and associated number." Because the plan that Claude writes can differ between runs, read your own plan first and adjust the search phrase to its actual wording. The edit itself is a call to the `replace` method on `planning_text`:

```python
old = "each with a question and answer format"
new = "each with a question and answer format and associated number."
planning_text = planning_text.replace(old, new)
```